Single sign-on for linked Claude organizations is configured at the level of the parent organization, and that setup serves all of them. A parent organization normally comes with Claude Enterprise and holds linked Claude Console or Claude Enterprise organizations. Some features follow a similar pattern. The Compliance API, which reads records for audits, is one: it is turned on once for the parent and then applies to every linked organization.